**Why no permission prompt reaches the channel in auto mode**

If Claude calls a channel's `reply` tool while Claude Code is in auto mode, the classifier makes the decision, no permission dialog opens, and the remote side has nothing to approve or deny. That leaves permission relay, which forwards approval prompts through a channel's MCP server, untested. The fix is to cycle modes with `Shift+Tab` until `⏸ manual mode on` shows in the status bar. Team and Enterprise organizations must also have enabled channels, which are still a research preview.